# Design note: keeping cost codes current in a chat export

**Goal.** A Claude Enterprise organization that is eligible for tags wants a table of claude.ai chats with their cost codes. Users set these as tags on chats outside projects. The Compliance API returns them from List chats and Get chat messages as a `tags` object of keys and current values, for example `{"cost_code": "CC-4410"}`.

**Rejected design.** Refreshing only the chats whose `updated_at` advanced is unreliable for this purpose. A tag change might not move that timestamp, so the table could keep an old cost code.

**Chosen design.**

1. Read the `claude_chat_tags_updated` activity from the Activity Feed to learn that tags changed.
2. Fetch the new values from the chat endpoints, using a Compliance Access Key with `read:compliance_user_data`. The activity can't supply them: it lists only the `tkey_` IDs of the changed tag keys, with no key text and no values.
3. Where a report must show which key changed, get the tag key by its ID. That lookup uses a different credential, an Enterprise Admin API key holding the `read:project_tags` scope.

**Known gap.** No `claude_chat_tags_updated` activity is recorded when a chat enters or leaves a project. The design adds a periodic full pass over List chats so that the table picks up the current `tags` of those chats.

**Error handling.** When the API can't read a chat's tags, it answers with a 503, and the job retries with backoff. On List chats the failure isn't confined to the affected chat. The whole page of results fails, so the job retries that page's request before it continues to the next page.